The errors sidecar of a Claude app eval, `errors.jsonl`, logs attempts that failed without a scorable output, and it is append-only across resumes. A `(case, rep)` pair, meaning one repetition of one test case, appears in it once per failed attempt. If that pair later succeeds and gets a row in `results.jsonl`, the success supersedes its error rows.